Golfers check course conditions through a club's C# kiosk. The developer is hunting for a place in the loop to rewrite failure text before Claude reads it, and can't find one.

The C# SDK's tool runner (beta), which executes Claude's tool calls automatically, exposes no hook for inspecting a tool result before it's sent. Control lives in the tool body: throw `BetaToolError` with the wording you want. The runner converts it to a `tool_result` with `is_error: true` and your content. In the tool's `BetaRunnableTool` definition:

```csharp
Run = async (toolUse, cancellationToken) =>
{
    try
    {
        return await CallExternalWeatherService(
            toolUse.Input["location"].GetString()!,
            cancellationToken
        );
    }
    catch (HttpRequestException ex)
    {
        throw new BetaToolError($"Course weather unavailable: {ex.Message}");
    }
},
```

`CallExternalWeatherService` is the kiosk's own function. The `catch` block is also where to log the failure if you need to inspect it before Claude sees it.